**Q: Will my already-installed local MCP servers stop working until I re-approve them?**

No re-approval is called for. Under SEP-1024, the Model Context Protocol (MCP) proposal created on 2025-07-22 about client security for local server installation, MCP servers that you have already installed keep working normally. The consent mechanisms, meaning the dialog that shows the full command, the explicit approval and the option to cancel, are required only for new installation flows. You would see the dialog when you install a new local server through a compliant client's one-click flow. SEP-1024 records the design as accepted, and the current MCP specification is authoritative for later changes.